**Catching a skill that the user invokes by name in Claude Code**

If a hook meant to watch skills stays silent when someone types `/skillname` in Claude Code, check which event it is on. Typing the command does not pass through `PreToolUse`, because a `PreToolUse` hook matched to the `Skill` tool responds only to calls that Claude makes. Direct invocation by the user triggers a different hook event, one that runs as the typed command expands into a prompt: `UserPromptExpansion`.